Marta teaches an evening programming class and wants a whiteboard example of merging two ranked search lists, with numbers that students can check by hand.

The Claude Academy course on Claude with Google Cloud's Vertex AI works such an example of Reciprocal Rank Fusion (RRF), which scores each chunk as `Σ(1 / (k + rank_i(d)))` using its rank in each list. It sets the constant `k` to 1 instead of the typical 60 for clearer results. Vector search ranks sections 2, 7, 6, and BM25 ranks sections 6, 2, 7.

- Section 2: 1/(1+1) + 1/(1+2) = 0.833
- Section 6: 1/(1+3) + 1/(1+1) = 0.75
- Section 7: 1/(1+2) + 1/(1+3) = 0.583

The final order is 2, 6, 7. Section 2 did well in both searches, Section 6 had mixed results, and Section 7 ranked lower overall.